To let listeners query a podcast transcript, a developer can place the whole transcript in the Claude prompt and accept questions against it. Books, papers and documentation become interactive knowledge bases the same way, and long-form content with images can go in with no increase in response latency. The prompt also has room for lengthy instructions and 20+ varied, high-quality example answers in place of the usual one or two, which can improve results. The feature behind this approach is prompt caching.